Survey evidence, damages experts and claim construction are not replaced by a flag list of infringement factors. A lawyer who needs any of the three will not get a stand-in for it from Claude's triage memo. That limit is declared by the infringement-triage skill itself, which ships in the ip-legal plugin of Anthropic's claude-for-legal repository, in its list of what it does not do.